**What tools does the Tomorrow.io Weather MCP App expose? I need the exact names.**

The Claude marketplace listing for the Tomorrow.io Weather MCP App names nine tools:

```
tio_mcp_apps_list_widgets
tio_mcp_apps_show_aqi_6
tio_mcp_apps_show_aqi_mini
tio_mcp_apps_show_aqi_pollen
tio_mcp_apps_show_aqi_pollutant
tio_mcp_apps_show_current_6
tio_mcp_apps_show_fire
tio_mcp_apps_show_summary
tio_mcp_apps_show_upcoming
```

All nine share the prefix `tio_mcp_apps_`. One of them, `tio_mcp_apps_list_widgets`, has `list_widgets` after that prefix, and the other eight continue with `show_`. Four of those eight include `aqi` in the name: `tio_mcp_apps_show_aqi_6`, `tio_mcp_apps_show_aqi_mini`, `tio_mcp_apps_show_aqi_pollen`, and `tio_mcp_apps_show_aqi_pollutant`. The remaining four end in `current_6`, `fire`, `summary`, and `upcoming`. The app itself offers eight widgets for weather, air quality, pollen, and wildfire risk.